**Email Campaigns & Newsletters - Poptin: what the plugin is and what it contains**

Email Campaigns & Newsletters - Poptin is a plugin listed in the Claude marketplace on claude.com, where its page carries an "Add to Claude" button. According to the listing, the plugin lets a user draft and analyze email marketing campaigns, send test emails, and send, schedule, pause, resume, or delete campaigns in Poptin.

A plugin in this sense is a package of several parts, and this one has three. The first is a connector, the piece that links to an outside service. It is named Poptin Email Campaigns, and it connects to mcp.popt.in. The other two parts are skills, each a named component covering a defined set of tasks. They are called analyze-poptin-email-campaigns and manage-poptin-email-campaigns.

The word "analyze" in the plugin's summary matches the first skill. The listing gives analyze-poptin-email-campaigns two jobs: reviewing the performance of Poptin email campaigns and inspecting saved segments. Both are carried out using the connected Poptin account, so the campaigns under review and the segments being inspected are reached through that account.

The names are easy to confuse because they share most of their words. Email Campaigns & Newsletters - Poptin is the plugin as a whole, Poptin Email Campaigns is its connector, and the two lowercase, hyphenated names ending in poptin-email-campaigns are its skills.